**Picking an access level by what people need to do**

Suppose colleagues should update the data inside a Claude artifact without altering the artifact itself. Give them Contributor access, which requires a Team or Enterprise plan and an artifact that stores shared data. If someone needs to open the artifact, leave feedback and download the files it offers, choose Commenter, which builds on Viewer. For a person who must also make changes to the artifact, choose Editor, the level that carries all Commenter abilities.